# Decision guide: approval and custom-tool URLs for web_fetch

This guide covers web_fetch settings in the `anthropic_beta_agent` resource of the Anthropic Terraform provider, a public beta that manages Claude Managed Agents resources as code. All of them sit under `tools.agent_toolset_20260401.configs.web_fetch`.

**Is the question whether a call needs confirmation?** That belongs to `permission_policy`, which governs whether web_fetch calls are auto-approved or must be confirmed. Its optional attributes are `always_allow`, `always_ask` and `auto`, and the schema shows no fields nested inside them. Which URLs are eligible is set elsewhere, in `url_sources`.

**Is the question which custom tools may supply URLs?** Then the block is `url_sources.client_tool_results`, and the choice depends on how many tools are involved.

- When a known set of tools should contribute, list them in `only.tools`. The list names the tools whose results contribute fetchable URLs.
- When a known set should be shut out, list them in `except.tools`. This list names the tools whose results do not contribute.
- When no custom tool should contribute, use "none". An empty `only.tools` list is rejected and cannot stand in for it.
- When no tool should be left out, use "all". An empty `except.tools` list is likewise rejected.

**How long may a list be?** Both `only.tools` and `except.tools` take from 1 to 128 entries, and each entry must carry a name that differs from the others.

**How is a tool identified?** Each entry needs a `name` string holding the tool's name. Matching is exact: an upper case letter and its lower case form count as different, so the spelling must agree with the custom tool's own name.